**`chat_cowork_unified` (product filter value)**

`chat_cowork_unified` is a value of `BetaAnalyticsProductFilter` in the Claude API's beta Analytics API. It refers to Chat and Cowork unified, which is Cowork's features inside claude.ai chat. When a member has Chat and Cowork unified turned on, that member's chat usage and Cowork usage are reported under `chat_cowork_unified` instead of under `chat` or `cowork`. The value is accepted as a filter only where Chat and Cowork unified is available.